**Q: Claude Code took a wrong approach three prompts ago. Do I have to talk it back out step by step, or is there some kind of undo?**

No need to prompt your way out. Claude Code has rewind, which takes the session back to a checkpoint, meaning a point you can revert to. Every prompt you send creates one, so the prompt where things went wrong has its own checkpoint. To open the rewind menu, double-tap Escape while the prompt is empty. The menu lets you roll back the code, the conversation, or both together, and it also offers two ways to summarize part of the conversation.